**We're on Claude Team. A new hire has a company email address but hasn't been added to our Claude organization yet. Why can't I invite her to a chat? And can I just send a public link instead?**

On Team and Enterprise plans, chat sharing stays inside your organization unless an admin turns on the setting Share chats externally. What counts is membership in the Claude organization. A coworker who isn't a member yet is treated as outside it, so you can invite her only if that setting is on.

A public link, which lets anyone holding it view a chat, isn't a workaround, because Team and Enterprise plans don't offer them.